**Preparing a machine so a private marketplace stays current**

Because Claude Code checks a private plugin marketplace for new commits in the background without ever prompting, the credential has to be saved before the check runs. The user's preparation is to sign in to their git credential helper so that it stores a credential for the host serving the marketplace. Background auto-update, once turned on, then authenticates through that helper. When the host is GitHub, the user runs `gh auth login` first and follows it with `gh auth setup-git`.